Communication and baseline fit go to a recruiter's phone screen; role-specific scope and leadership go to the hiring manager interview; collaboration and working style go to a peer interview with a team member; technical depth and problem-solving go to a skills/case interview with a senior IC (individual contributor). That four-stage division of competencies is the sample Interview Stage Map given in the job-post-builder skill's interview guide reference, part of Anthropic's small-business plugin.